The Orshot connector for Claude includes tools for account status, uploads, brand assets and cleanup. The following appear in its Claude marketplace listing:

```
orshot_auth_status
orshot_create_upload_url
orshot_confirm_upload
orshot_create_image_upload_url
orshot_confirm_image_upload
orshot_add_brand_color
orshot_discard_social_post
```

A further group of delete tools covers brand audio, colors, fonts, images and videos, along with dynamic URLs, templates, template folders and workflows. One example from that group is `orshot_delete_template`.